An unconfigured practice profile leaves nothing to tailor posture, jurisdictions or the approval chain to. The sign is leftover template text, either `[Your Company Name]` or `[PLACEHOLDER]`, in the ip-legal plugin's `CLAUDE.md` file. A user in that position can reply "provisional" and get a patent triage built on generic defaults, or can spend what the prompt calls 2 minutes on `/ip-legal:cold-start-interview` to set the profile up first. Offering that pair of options is what the `fto-triage` skill in Anthropic's claude-for-legal repository directs Claude to do when it loads the profile.